**If my agent trades a vaulted secret for an OAuth token, is that token hidden from the sandbox too?**

*I figured anything derived from a vault secret would be masked the same way.*

It isn't. For `environment_variable` credentials in Claude Managed Agents (beta), substitution runs in one direction: the sandbox's placeholder becomes the real secret on outbound requests. Responses coming back are not redacted. When a client uses the stored secret to obtain a session token, as in an OAuth client-credentials grant, that token reaches the sandbox in its real form.

For flows built on an exchange, move the exchange out of the sandbox. Perform it yourself, then store the token you receive in the vault instead of the secret that obtained it.